**What does `is { } details` do in this Claude refusal check? I haven't seen that syntax before.**

```csharp
if (response.StopReason == "refusal" && response.StopDetails is { } details)
{
    Console.WriteLine($"Category: {details.Category?.Raw()}");
    Console.WriteLine($"Explanation: {details.Explanation}");
}
```

It is C# pattern matching: the pattern succeeds only when `StopDetails` is non-null, and it binds that value to a new variable named `details`. Together with the first condition, the line confirms that Claude refused the request (`StopReason` equals `"refusal"`) and hands you the structured details in a single step.

Inside the block, the Anthropic C# SDK gives you two things to read. `details.Category?.Raw()` returns the value of the refusal category, with `?.` guarding against a null `Category`. `details.Explanation` holds the explanation for the refusal.